**Data's retrieved for my memo. Which analyses should I ask Claude to run?**

In the Analyze phase of Claude's investment memo workflow, which follows data retrieval from Daloopa and S&P Global, one prompt can cover segment growth, cash conversion, margins, segment mix and concentration risk. For Microsoft:

```
Analyze the trends in Microsoft's cloud segment growth versus overall company growth. Calculate the free cash flow conversion rate and compare margins to the prior year. Also compare Microsoft's revenue growth and margins against the competitors we identified to assess relative performance. Identify any notable changes in segment mix and flag any customer concentration risks from the business relationships data.
```

The results show whether cloud is becoming a larger share of the business, how efficiently earnings convert to cash, and whether profitability is improving or declining.